Workload Identity Federation was one way for Rust code to authenticate to the Claude API as of December 16, 2026, alongside an API key and an `ant` CLI profile. Once authenticated, that code could work with typed requests and responses, stream output, use structured outputs, retry, paginate, and emit OpenTelemetry traces. All of this came from the Rust SDK, which launched in public beta on that date.